**MCP Connector credential type in Claude Tag**

**MCP Connector** is a credential type in the Claude Tag custom connector form. It is an OAuth sign-in to one of the providers in the picker, or to a remote MCP connector that the organization has added on claude.ai. An admin signs in once, and the agent acts as that account. For a remote MCP connector, fixed headers can be sent instead of signing in. The MCP Connector type can't connect other OAuth APIs.